A session that appears in the Console but cannot be loaded in the browser is either archived or owned by an agent other than the one in `CLAUDE_AGENT_ID`. In the Chat SDK × Claude Managed Agents quickstart, that produces a 404 from `/api/history`, and the function responsible is `ownedSession`. A conversation can also lose its session through archiving, deletion or termination, or because `.env` was pointed at another agent. The user then starts a fresh chat and can still find the earlier transcript in the Console. The wording shown in that case is "This session has ended on the server".